**Ever since we added web search to our Claude API agent, we're seeing cache writes in places where we never put `cache_control`. Is something busting our cache?**

Writes after tool results are expected and don't indicate an invalidator. When a request already uses prompt caching, server tools such as web search automatically insert a 5-minute cache write after their results, at a position you didn't mark. The 5-minute writes are reported in `usage.cache_creation` under `ephemeral_5m_input_tokens`.

Switching web search on or off between requests is a separate matter. That toggle keeps the tools cache but invalidates the system and messages caches. If your cache reads are collapsing, check for a real change like that by diffing consecutive payloads.